**Q: So I was going through the attributes of Anthropic's `anthropic_beta_claude_tag_slack_workspace` data source in Terraform, and I figured the parent-channel level must have its own field, something named after the parent. Is that how it works?**

No, the field name is the same one the ordinary channel level uses. The `slack_parent_channel` level holds one read-only string called `slack_channel_id`. Here it is the parent channel's identifier, and it starts with `slch_`.

This holds under `sources.environment_id`, `sources.guest_policy` and `sources.instructions`, the members of `sources` that report which settings level supplies the session environment, the guest policy and the instruction text. For the environment, the full path is `sources.environment_id.slack_parent_channel.slack_channel_id`. Only the enclosing level, `slack_parent_channel` or `slack_channel`, distinguishes a parent channel's identifier from a channel's.